**How fast can I push plugin installation settings? I figured each Plugins API endpoint had its own quota.**

The write quota is shared, not per endpoint. Set Plugin Installation Setting (`POST /v1/organizations/plugins/{plugin_id}/installation_settings/{target}`) is limited to 60 requests per minute per organization, and that allowance is pooled across every Claude Plugins API request that creates, changes or deletes something. If another job in your Claude Enterprise organization is making Plugins API writes at the same time, those requests draw from the same 60 per minute. The limit is counted for the organization, so plan bulk updates of installation settings around that total.